`._input()` followed by `.convert(...)` reads tool input on the non-beta path of the Claude API Java SDK. It is needed because `ToolUseBlock` and `ServerToolUseBlock` have no `.input()` method. The target can be `Map.class` or a class of your own, such as `MyInput`, which has to be a record or carry `@JsonProperty` on its fields. The beta `BetaToolUseBlock` differs in that it offers `.input(MyInput.class)`.

```java
._input().convert(Map.class)
._input().convert(MyInput.class)
```